Under FIFO (first in, first out), the oldest lots should be consumed first, so the TRES Finance plugin for Claude Code tells Claude to confirm that lot ordering agrees with whichever method was declared. Claude is also asked how many disposals carry lot detail, which ones lack lot data, and how many drew on lots acquired in another wallet, a pattern called cross-wallet lot consumption. These four checks are added to the full Transaction Ledger checklist when the tres-report-analyzer playbook handles a TRES Cost Breakdown report (`COST_BREAKDOWN_RAW_TRANSACTIONS`).